# True or false: six claims about Linked billing apps

Linked billing lets customers pay for a product's Claude usage through their own Claude organization, using an OAuth app that the developer registers in the Claude Console.

**"Every API call from my product needs the beta header."** False. Linked billing is in beta on the Claude API under `user-profiles-billing-2026-10-01`, but the header is required only on requests that send `billing_policy`.

**"The interface is frozen."** False. Claude Platform OAuth is a Beta Service, prerelease software governed by your agreement with Anthropic (the Commercial Terms of Service, for example) and the Service Specific Terms. Its endpoints, parameters, and behavior may change, and it might not suit production use.

**"Any organization member can finish the setup."** False. Each step calls for the Admin role. The organization must also pay Anthropic directly, through prepaid credits or invoiced billing, which excludes organizations billed through a cloud marketplace.

**"I can create the app before authentication is ready."** True. **Skip for now** gets you past both the client authentication dialog and the **API authentication** screen. You complete those settings later, and meanwhile the app's page warns about what to set up next.

**"'Anthropic Insights' is an acceptable app name."** False. A name can't start with "Anthropic", "Claude", or a look-alike, and "official" can't be placed beside either word. Because customers see the name when approving, lead with your product's name, as "Example Analytics for Claude" does.

**"Customers can link as soon as the app exists."** False for most of them. New apps are in testing, and only people on the **Test users** list can link until the app is published and live.